**What is Zingage, and how big is it?**

Zingage is an AI-powered platform for home care, and it serves 400+ home care agencies. Its co-founder and CEO is Victor Hunt. Anthropic's page for the on-demand webinar "From 0 to 1: How Zingage Built AI-Powered Home Care on Claude" says that Hunt built Zingage from a personal mission into the platform that now reaches those agencies. The company is built on Claude, Anthropic's AI model, which Hunt's team deployed as the operational backbone for home care. Hunt is also a featured speaker in that webinar, where he gives his own account of the work.